A help desk technician at a retail chain has a ticket from a store planner: "I can't ask for the tool I need in Claude." He suspects that an administrator shut off requests for it, and he wants to confirm.

The Claude API's beta Organization reference calls such a restriction a Connector Request Block, and two read calls show it:

```
GET /v1/organizations/connector_request_blocks
GET /v1/organizations/connector_request_blocks/{directory_connector_id}
```

The first lists all of the organization's Connector Request Blocks, ordered with the most recently set first, which helps if the planner's problem began only this week. The second retrieves the block for one directory connector, so with the connector's ID in hand the technician can check that single case directly.